New to her team, Aisha wants Claude Code to trace how sessions time out across a codebase she has never seen. Answering means opening many long files. The last time she asked something similar, those reads filled her conversation and left less room for the change she had come to make.

Sending the research to a subagent solves this. In Claude Code, a subagent works in its own separate context window, so the contents of the files it reads stay there and not in Aisha's main window. Only the subagent's summary and a small metadata trailer come back to her conversation. She can ask for it in her prompt:

```
Use a subagent to research how session timeouts are handled
```

Her own context window then stays available for the edit itself.